Halfway through the AWS KMS Create key wizard, the developer of a language-tutoring service is tempted to tick her own role as administrator and add an outside account so that Anthropic can reach the key. She has already written a key policy, the JSON document that says who may use the key.

For customer-managed encryption keys (CMEK) on Claude Platform on AWS, those screens stay empty. Select no key administrators, because the prepared policy already gives your AWS account full admin control. Select no key users and add nothing under **Other AWS accounts**, because the policy already grants the needed access, naming the service principal `aws-external-anthropic.amazonaws.com`.

At the Edit key policy step, click **Edit** and replace the whole policy with your own. Click **Next**, then **Finish** on the Review step.